The zombie list is one item of the weekly Drift check in the `handoff` skill of Anthropic's On-Call Kit. It contains open incidents with no update for longer than a templated threshold, written `{{72h}}` in the skill. Each entry carries its three-leg staleness evidence as set out in the lifecycle section of `ONCALL.md`, and is framed as "close it or update it". Citing the kit's rule 2, the skill says these incidents are never closed by Claude.